**Q: I'd like the same script to run on my laptop and on our build server with no secret string in the repo. How does the Claude API SDK client find credentials if I hand it nothing?**

Two routes keep the secret out of your code. The first is the `ANTHROPIC_API_KEY` environment variable:

```bash
export ANTHROPIC_API_KEY="<your key>"
```

The second is signing in with the `ant` command-line tool:

```bash
ant auth login
```

After `ant auth login`, construct the SDK client with no arguments and leave the constructor empty. You could use the login on your laptop and the environment variable on the build server, with identical application code in both places. Doing either of these is also the standard remedy when the Claude API answers 401 `authentication_error`.